**Saving files from deleted sessions before an upgrade**

Files belonging to already-deleted sessions may still exist on a Kubernetes cluster running self-hosted Claude Managed Agents, since certain older releases leave those `/workspace` volumes in place. Anything valuable there has to be copied elsewhere first, because the loss that follows is permanent. The event that removes the leftover volumes is the upgrade from one of these earlier releases.